A developer of a travel-planning agent switched off up-front reasoning on Claude Sonnet 5.5, then saw `thinking` blocks in responses between the flight search and the hotel search. Assuming a bug, he wrote a filter that drops them before the next request.

The blocks are expected. On the Claude API, Claude Sonnet 5.5 turns thinking off with this setting, at `high` effort or lower:

```json
{"thinking": {"type": "between_tools"}}
```

In this mode Claude Sonnet 5.5 does no thinking before it responds. It does write short notes between tool calls. These notes are progress updates, and they are delivered as `thinking` blocks holding summary text.

He should remove the filter and send the blocks back unchanged, together with the rest of the turn.